The k12-lesson-differentiation skill, in Anthropic's anthropics/k12-teacher-skills repository, prescribes an extra sentence when two conditions hold: no learner needs were mentioned, and the pre-generation question under rule R8 (scope and defaults) was never asked because scope was already specified. Claude then adds this to its first response: "No specific learner needs were provided — I've applied UDL defaults (sentence supports and vocabulary across all tiers). Share any ELL levels, IEP goals, or specific student data and I'll adjust." UDL stands for Universal Design for Learning.